Claude Academy's nonprofit data-handling tutorial, which covers the Claude Team and Enterprise plans, is built to produce three results. The first is a written answer to "how is my data used by Claude?", with links to public pages that the executive director, board or legal counsel can check for themselves. The second is a one-page AI use policy that leadership has signed. The third is an invitation for every staff member to the organization's Claude account, which moves AI use off personal accounts and onto the account the admin governs.